An indie developer is making a research companion for historical novelists. It has to look things up online, pull down pages, search through manuscript files and patch chapters. He has begun writing a function for each ability, and he dislikes that the companion goes silent whenever a slow command is under way.

Most of those functions are unnecessary in Claude Managed Agents. The agent toolset provides eight built-in tools that the agent uses in its sandbox, the environment where its tool calls run: bash, read, write, edit, glob, grep, web fetch and web search.

The silence has its own remedy. With async tools in Claude Managed Agents, the agent keeps working and responds to your messages while its tool calls run, so a novelist can ask a follow-up question before a long command finishes.